**Q: Picked the remote MCP server I want Claude to use. Where do I begin: code, credentials, something else?**

Begin by reading the documentation for that specific server. This is step one of connecting Claude to a remote MCP server, a third-party service that offers remote access to services and tools over the MCP protocol. The full order is:

1. Review the documentation for the server you chose.
2. Ensure you have the necessary authentication credentials.
3. Follow the server-specific connection instructions from the company that provides it.

The connection itself uses the Anthropic MCP connector API. Before you connect, also review the server's security practices and terms, and go ahead only if you trust the server.